A frontline sales manager has six one-on-one meetings this week and wants facts about each rep's activity, without producing a leaderboard. The `manager-report` skill in the Common Room plugin suits her, because its README says that it never scores or ranks reps.

Asking "How's my team doing" produces a team snapshot with team totals and per-rep activity counts. For an individual meeting, "prep me for a 1:1 with [rep]" gives 1:1 prep with coaching flags. She can ask "which plays did my team work" to see the plays, and the skill also reports trends.

Any list in the report can become a segment in Common Room, so a list that she wants the team to follow up on can be saved.